**Q: Can I queue a message on a Claude SDK message thread without firing an API call?**

Call `thread.append(...)`. It adds messages to the helper and sends no request. The name is `thread.Append(...)` in C# and Go, and `$thread->append(...)` in PHP.

The helper belongs to message threads, a Claude API beta (header `message-threads-2026-08-12`) in which the server keeps the conversation for a short time and later requests carry only new messages. Appended messages are staged until a turn goes out. They also survive a refusal: when a response has `stop_reason: "refusal"`, the helper takes back the messages given to that call, but appended messages stay staged. Your next turn sends them in a new create request along with the conversation from before the refused turn.